Agent pods at a music licensing marketplace are turning up beside the catalog API, although three nodes were set aside for them. The engineer searches the cluster for a separate placement setting and finds only a short definition that names the container runtime.

In self-hosted Claude Managed Agents, that definition is a Kubernetes RuntimeClass, and it selects both the runtime and the nodes for sandbox pods. The `runc` class needs its `scheduling` block, because without it sandboxes can run beside other workloads:

```yaml
scheduling:
  nodeSelector:
    cma.anthropic.com/sandbox-node: "true"
  tolerations:
    - key: cma.anthropic.com/sandbox-node
      operator: Equal
      value: "true"
      effect: NoSchedule
```

Placement matters here because `runc`, the standard container runtime, lets agents' commands share the node's kernel. A flaw in that kernel can give an agent control of every pod on the node, which in this cluster would include the catalog API.